Priya runs a small online shop that sells handmade candles, and she advertises on TikTok. She already works in Claude on other parts of the business, and she wonders whether her TikTok advertising could be handled there too.

A plugin in the Claude marketplace covers this. It is called TikTok Ads by Markifact, and its listing is at claude.com/marketplace/plugins/tiktok-ads-by-markifact. The listing opens with its purpose: "Create, manage and report on TikTok Ads in Claude." Those three verbs match what Priya needs: setting up new advertising, adjusting what is already running, and checking how it performed.

The plugin works through Markifact's TikTok Ads MCP, and Markifact says that every change waits for the user's approval. Priya's starting point is the TikTok Ads by Markifact page in the Claude marketplace.